**For an AWS KMS key on `POST /v1/organizations/external_keys`, I assumed everything nests under `provider_config`, user profile included. Is that right?**

Only the provider details go there. In the Claude API's Create External Key request, `provider_config` holds the KMS provider's identity, which for AWS means `type` set to `"aws"` and `kms_arn`, the full ARN of the key. The `user_profile_id` field, which ties the key to one of your customers, sits at the top level beside `provider_config`:

```json
{
  "provider_config": {
    "kms_arn": "arn:aws:kms:us-east-1:111122223333:key/abcd1234-5678-90ab-cdef-000011112222",
    "type": "aws"
  },
  "user_profile_id": "uprof_01SDCCSbTxrXDpWc1phhtcfK"
}
```

On Claude Platform on AWS, `kms_arn` cannot be an alias ARN, and a key that belongs to your own organization has to be single-Region.